**Partners using Claude Opus for faster vulnerability fixes**

Finding and fixing vulnerabilities faster, and deploying AI defense at scale, were the two uses of Claude Opus that Anthropic attributed to partner companies on May 21, 2026. Three companies were named among them: Accenture, Palo Alto Networks, and Wiz. Anthropic's account of their work appeared under the headline "How our partners are putting Opus to work for cybersecurity."